**A discount, not a refund: the limits of fallback credit**

The word "credit" suggests money coming back, but fallback credit on Claude Platform works as a repricing of one part of one request. The feature is in beta (header `fallback-credit-2026-07-01`) and applies when a refused request is retried on another model, the fallback model, using a token that came with the refusal.

The repriced part is narrow. Tokens that the refused request read from its cache are charged on the retry at the fallback model's cache read price instead of its cache write price. That read price is not one number across the platform; it depends on the model. Every other token is billed at the usual model prices, and a partial response that the developer sends back counts as ordinary input.

Earlier charges stay where they are. Neither the refusal nor any server tool that ran before it is paid back. The credit also never arrives late: once a retry has been served at the normal price, no adjustment follows. A retry that the API rejects, on the other hand, isn't billed.

Caching itself carries on unchanged. The credited retry still writes the cache on the fallback model, which lets the next turn on that model read it. Only the bill differs.

Finally, a redeemed token can be worth nothing. When the fallback model's cache already holds the prompt, for example, the amount can be zero even though the token was redeemed.